Cody, Sourcegraph's AI coding assistant, analyzes the entire codebase so that its context-aware chat and other tools account for the full project scope rather than isolated code snippets. Beyang Liu, Chief Technology Officer and Cofounder of Sourcegraph, said in Anthropic's case study that "Cody accelerates the inner loop of software development." He listed inline completions, codebase-aware chat, inline editing, and tools that alleviate some of the day-to-day burdens developers experience.